Each chat turn in a public library's book-recommendation assistant gets a homemade UUID, and the developer throws away everything in Claude's response except the text. She later wants to trace a record of an Anthropic employee's view back to the branch kiosk and conversation involved, and her UUIDs appear nowhere in it.

Access Transparency, available to eligible customers, writes an `anthropic_access` event to the Compliance API Activity Feed for each such human view. The join key is `resource_details.id`:

```json
"resource_details": { "type": "message", "id": "msg_0ExampleExampleExample" }
```

That value is the same `msg_...` ID that the Messages API returns in the `id` field of every response body. She should store `id` beside her own metadata, such as application, end user or conversation, and look up `resource_details.id` when an event arrives. Requests whose `id` she never logged have nothing to join against.